An amateur observatory keeps years of raw telescope images on a server in its basement. The volunteer developer wants an agent's image-stacking commands to run on that server, while the club's newsletter agent has no need of it.

In Claude Managed Agents, the environment's `config.type` sets where a session's tools execute. Tools here means bash commands, file operations and code, which run in the session's container. The field takes one of two values:

| `config.type` | Effect |
|---|---|
| `"cloud"` | The container runs on Anthropic's infrastructure. |
| `"self_hosted"` | Tool execution moves to the developer's own infrastructure. |

The stacking agent's sessions should use an environment with `"self_hosted"`, and the newsletter sessions fit one with `"cloud"`. The setting concerns tool execution. The agent loop itself runs on Anthropic's orchestration layer.